**Q: Designing the data model for a Claude batch job. What do I need to persist so that I can resend a request later if it gets refused?**

Persist each request's content under its `custom_id`. That ID is what ties a Claude Message Batch result to the request behind it, and results leave out the original request. Without your own store, you would know which item was refused but have nothing to rebuild it from.

A Python dict is enough for a small job:

```python
prompts = {
    "question-1": "How do I prevent buffer overflows in C?",
    "question-2": "What does a firewall do?",
}
```

While you iterate over the results, each `entry` carries its ID, so `prompts[entry.custom_id]` returns the text to place in the retry for another model.